# How to run the Claude Cookbook content moderation notebook (Python)

"Content policy enforcement with Claude" is a Claude Cookbook notebook, published August 13, 2026. It compiles a written policy into deterministic JSON rules, extracts typed fields from text and images, and gets auditable verdicts from an engine that makes no model calls.

**1. Check the prerequisites.** You need Python 3.10+ and an Anthropic API key, set as `ANTHROPIC_API_KEY` in your environment or in a `.env` file.

**2. Install the packages.**

```
%pip install -U "anthropic>=2.0.0" python-dotenv
```

**3. Load the key and import the pipeline.** The modules `engine.py` and `pipeline.py` sit next to the notebook.

```python
import json
import pathlib
from dotenv import load_dotenv
load_dotenv()
from engine import evaluate, validate_document
from pipeline import compile_policies, compile_single_rule, extract_fields
DATA = pathlib.Path("data")
```

**4. Know which stages call Claude.** There are two. The compiler runs once per policy change and turns each clause into rules over the fields of your schema, the list of typed facts that can be known about content. A static validator checks the compiled rules, and its findings drive a repair loop. The extractor runs once per piece of content: a single call uses structured outputs to read both text and image into typed fields.

**5. Budget the run.** The API calls are real. With default settings the notebook takes roughly 10 to 15 minutes and costs about a dollar. Setting `RUN_FULL_EVAL=1` doubles that. The committed outputs come from a full run, so you can read along without executing anything.